**Q: In the LSEG Financial Analytics Plugin I keep seeing labels like `~~qa` and `~~yieldbook`. What are they, and is that how commands call tools?**

Those labels are category placeholders. Commands in the plugin reference MCP tools by their exact tool name, for example `bond_price` or `interest_rate_curve`. The categories exist to organize the tools for clarity, and there are 11 of them:

- `~~bond-pricing`: Bond Pricing
- `~~fx-pricing`: FX Pricing
- `~~ir-curves`: Interest Rate Curves
- `~~credit-curves`: Credit Curves
- `~~fx-curves`: FX Curves
- `~~options`: Options
- `~~swaps`: Swaps
- `~~volatility`: Volatility Surfaces
- `~~qa`: Quantitative Analytics
- `~~time-series`: Time Series
- `~~yieldbook`: Fixed Income Analytics

The two labels you noticed therefore name the Quantitative Analytics and Fixed Income Analytics groups, not individual tools.